A person who starts a conversation on a computer and later wants to see it on a phone needs that conversation to follow them. Anthropic's assistant Claude handles this by syncing conversations from device to device. The available ways in are a web app, a desktop app, and a mobile app, and moving among the three keeps the same conversations at hand.